The workspace list of a telemetry destination in the Claude API has a size limit of 1,000 workspaces. This list names the workspaces whose spans go to the destination (an `include` list) or the ones whose spans do not (an `exclude` list). The beta endpoint Add a Telemetry Destination Workspace adds entries to the list one at a time, and the list holds no more than 1,000 of them.